The bad actor ranking in the Claude for Manufacturing plugin's breakdown-diagnosis skill needs maintenance history across the asset base rather than for one machine. With live maintenance history for all assets, it gives a full ranking. With exported maintenance history, it also gives a full ranking, at the export's freshness, which is stated. Where asset coverage is partial, Claude is told to rank what is covered, list what is not, and never imply that the uncovered assets are clean.